A systems administrator is setting the baseline configuration for a geology department's laptops. A researcher tells her that the AI research tool "encrypts its own stuff," and suggests leaving those machines out of the disk policy.

The claim is only partly true. The Claude Science desktop app stores its data in a local folder, and the encrypted parts are the sign-in tokens and the credentials that members store for compute and cloud storage. The rest of the folder, such as conversation history, project files and saved memory, relies on operating-system permissions. She should therefore apply the department's full-disk encryption and device management policies to that folder. The standalone app closed on December 16, 2026 (January 8, 2027 for Enterprise), but saved work wasn't deleted, so the laptops still belong under the policy.